**`retired_keys` and `retired_buckets` on disabled controls**

`retired_keys` and `retired_buckets` are arrays that remain present when the `cmek` (customer-managed encryption key) and `storage` controls have `type: "disabled"`. They appear in responses from Get Google-Managed Data Controls, a beta Claude API endpoint for Claude on Google Cloud's Agent Platform. In this excerpt of an example 200 response, the retired key has `expires_at`, `external_key_id` and `region`, while `retired_buckets` is empty:

```json
{
  "cmek": {
    "retired_keys": [
      {
        "expires_at": "2026-09-29T09:14:03Z",
        "external_key_id": "ekey_01SDCCSbTxrXDpWc1phhtcfK",
        "region": "us"
      }
    ],
    "type": "disabled"
  },
  "storage": {
    "retired_buckets": [],
    "type": "disabled"
  }
}
```